**What does an older Claude Desktop on a Mac do if my configuration profile includes a key from a newer release? Will it wipe the user's setup?**

No. On macOS, Claude Desktop doesn't see a profile key that its version doesn't recognize, and it keeps its settings. That differs from Windows and Linux, where an unrecognized key can turn off settings, including the connection.

The profile still has effects, though. It changes behaviors on the Mac as any Claude Desktop profile or policy does. For instance, an unset `remoteFileDownloads` means `limited` for downloads from an SSH host, and shell commands in Code sessions can end up reaching no host. Update the device before adding a key that its version doesn't recognize.